Job seekers send résumés to a career-coaching service in whatever format they have, mostly Word, and some attach an Excel sheet tracking their applications. The developer planned to forward each attachment to Claude untouched, the same way PDFs are handled.

That plan works for PDFs but not for these files. The `document` content block in Claude's Messages API doesn't support binary formats such as .docx or .xlsx. They need converting to PDF or to text before the request is built.

So the service adds a conversion step. A Word résumé can be exported to PDF and sent like any other PDF. The tracking sheet can be saved as .csv, which is plain text: upload it to the Files API with the MIME type `text/plain`, then reference its `file_id` in a `document` block.